A security reviewer at a fitness-coaching app must confirm that the platform team's role can ask Anthropic for higher limits on Claude Platform on AWS. The role carries an AWS managed policy plus a custom statement permitting `Create*` on this resource:

```text
arn:aws:aws-external-anthropic:us-west-2:123456789012:workspace/wrkspc_01AbCdEf23GhIj
```

That custom statement doesn't help. The two actions behind the Claude Console's **Request higher limits** form, `aws-external-anthropic:ListAccountRateLimitIncreaseRequests` and `aws-external-anthropic:CreateAccountRateLimitIncreaseRequest`, are scoped to the account. Each must be allowed by a statement with `"Resource": "*"`. Statements aimed at workspace ARNs never grant them, even when a `List*` or `Create*` wildcard matches the action name.

The managed policy needs a look as well. `AnthropicFullAccess` grants both actions. With any other policy, other AWS managed policies included, the reviewer has to open the policy document and verify that an allowing statement with `"Resource": "*"` covers each action.